**Q: Import finished. Where did everything go, and are my project instructions active already?**

In Claude Desktop on third-party (3P), where the app uses your organization's own inference provider, the two kinds of imported claude.ai content land in different places. Chats show up in the sidebar. Projects show up on the **Projects** page, one entry for each project you imported.

Custom instructions are not active yet. When an imported project has them, Claude Desktop displays them on that project's page, and they take effect only after you have reviewed and accepted them. Open the page of each project that had instructions on claude.ai, read them, and accept them there.